A sales rep has added a saved set of call-preparation steps to Claude. Before each meeting he opens a chat and wonders whether he has to attach something or press a button to make Claude use those steps.

He doesn't. What he added is a Claude Skill, a packaged procedure with a name and a description. Once a skill is added, Claude recognizes it and loads it automatically when the user describes a task that references the skill's name or description. If his skill is described as preparing for sales calls, a request like "help me prep for tomorrow's sales call" is the kind of wording that points to it.

He can confirm the match by looking for "Reading [skill's name]" in Claude's thinking. Skills work on Free, Pro, Max, Ultra, Team and Enterprise plans with Code execution and file creation turned on.